Reviewing a pull request for a bridge-inspection report analyzer, a tech lead finds an invented effort name and a comment: "probably needs a special header to unlock." The author hoped that the agent's most thorough setting had access to something stronger than the published options.

The lead can reject both ideas. Effort on the Claude API takes documented values, and no hidden level exists above them. Anthropic's Python example of an orchestration mode, a session-level switch that makes the agent fan work out to parallel subagents, uses one of those documented values:

```python
MODEL = "claude-opus-5-6"
EFFORT = "xhigh"
```

The example applies this effort at the top level of each request, a placement that needs no beta header. The rest of the mode comes from two other pieces: a mid-conversation system message announcing it, on models and platforms that support such messages, and standing consent written into the orchestration tool's description.